**Redirects and unexpected statuses in Claude Tag's gateway connection check**

Claude Tag's gateway connection check, run from the **Connect a gateway** dialog in Federated agent access, doesn't follow redirects. Your gateway has to answer the check's empty `POST` directly at the address itself. The check expects 401 or 403 for a token whose subject isn't your organization and 2xx for the **Control subject** token, and any other status fails it. That includes a 503, which usually means the gateway can't reach `https://identity.anthropic.com` to fetch the signing keys.